**BetaComplianceReviewFederatedActorProvider**

`BetaComplianceReviewFederatedActorProvider` is the type in Anthropic's beta Compliance review API that represents the cloud account a federated actor called from. A federated actor (`BetaComplianceReviewFederatedActor`) is one of the four kinds of actor to which the API can attribute a message. The provider type has two variants, one named for AWS and one for GCP:

```
BetaComplianceReviewFederatedActorProvider = BetaComplianceReviewAWSProvider or BetaComplianceReviewGCPProvider
```